**Attack paths and Rubrik Code Guardian**

A security review can report each weakness it finds as a separate item, or it can ask how those weaknesses combine. An attack path is the second kind of result: a chain in which several separate weaknesses link up into a real route to an organization's systems. Rubrik Code Guardian, an AI code security service powered by Claude, is built around this idea. Its Claude Marketplace listing says that security and engineering teams use it to find the vulnerabilities attackers would actually exploit, and its stated aim is to "Find the attack paths in your code that matter, and fix them first."

According to the listing, the service uses Claude to review a secure copy of a customer's repositories, which can be hosted on GitHub or Azure DevOps. Claude's task in the review is to trace how weaknesses connect, approaching the code the way an attacker would. The feature that presents the outcome is called attack path discovery. It shows a team where individual weaknesses join into a route to its systems, instead of handing over a long list of isolated flaws.

The listing describes the whole analysis as grounded in three things that belong to the customer: its code, its architecture and its security context. A related feature, context-aware review, lets a team add its own business and repository context. The purpose given for this feature is that the results should fit how that particular team builds and ships its software.